Midway through improving a Claude-powered real estate listing writer against an eval, an engineer decides that the scores need more reps, meaning more repeat runs of each case. The extra runs would push spending past the ceiling that her manager approved. She considers quietly dropping a third of the cases to compensate.

An eval hill-climb by default runs the same case set every round, and it never silently subsets that set to fit a budget. The number of rounds, the reps and the case count behind the approved estimate must match what is actually run. When a later change in reps or in the data split takes the total above the ceiling, it has to be raised before proceeding. The engineer pauses, shows her manager the new total, and gets a decision before launching the next round.